A Claude user who wants a scheduled check-in on something they are working toward can type it into the monthly recap, and Claude sets up the check-in with them. This part is called "Goals," and it needs a Pro, Max, or Ultra plan, so Free users get the recap without it. For a conversation right away, iOS and Android users can pick one of three questions, each of which starts a new chat. Those questions appear under "A moment to reflect." Memory has to be turned on for the recap to show.